**Finished comparing certificates and tokens. Where do we pick up?**

*We're partway through the compromise response for our Claude Enterprise MCP tunnels and detoured into "Check each tunnel." Start over from the top?*

No. Return to the step that sent you to the check and continue from there. For example, if you came from the archive step because only an Owner's account could be compromised, go back to it and archive only a tunnel with an unknown certificate or token. If no tunnel has one, the Owner stops and tells the engineer who runs the stack. Archiving is permanent, and you add your connectors again afterward with new URLs.

A tunnel that failed the check needs no second check, so skip it if a later step calls for the check again.